**Q: I'm completely new to Xsolla and have no account or API keys yet. Does the Xsolla AI Toolkit for Claude assume I already have those?**

It has a skill for exactly that stage. The merchant-setup skill in the Xsolla AI Toolkit, a plugin in the Claude marketplace, is a guide for setting up a new Xsolla merchant account and obtaining API credentials. Its description says to use it whenever a user needs to create an Xsolla Publisher Account or get API keys. Merchant setup is also one of the guided, end-to-end workflows named in the plugin's overall description, which notes that the toolkit calls Xsolla REST APIs directly.